**Q: When does LetsFG charge my card, and what happens if the fare moves after I've seen it?**

LetsFG makes three statements about this in its Claude marketplace listing. First, the price it shows is the total you pay. Second, your card is charged only once the booking is confirmed, so no charge comes before that point. Third, if a price changes, LetsFG asks you first. These are LetsFG's own commitments for its flight and hotel booking plugin, and they sit alongside its rule that nothing is booked until you click Approve in an e-mail from LetsFG.